**Why a remote server entry with OAuth gets dropped**

A remote MCP server can vanish from Claude Desktop on 3P (third-party) because of how its `oauth` object is written in `managedMcpServers`. The object below sets `clientSecret` with no client ID, so the app discards the entry:

```json
"oauth": { "clientSecret": "<secret>" }
```

Only `scope`, `appendOfflineAccess` and `additionalRedirectReferrerHosts` can stand alone, in which case a client is registered automatically. Every other bring-your-own-client member depends on `clientId` being present.